Two variants of a film-festival scheduling agent live in one project folder, and the developer wants each to use its own journal file without editing code between runs.

Both variants derive from Anthropic's Python orchestration mode example for the Claude API, which builds a session-level switch for fanning work out to subagents. The example already takes its journal location from the environment:

```python
MODEL = "claude-opus-5-6"
REQUEST_TIMEOUT_SECONDS = 600
JOURNAL_PATH = os.environ.get("ORCH_JOURNAL") or "orchestration_journal.json"
```

Give each variant a different `ORCH_JOURNAL` value at launch. When the variable is missing, the path falls back to `orchestration_journal.json`, so both would point at the same name. The model, `claude-opus-5-6`, and the 600-second request timeout are plain constants in the file, so changing those means editing the code.